**Message Batches under linked billing: two separate refusals**

Message Batches rejects Claude Platform linked billing (beta, on the Claude API) in two ways. Linked billing lets a customer's Claude organization pay for your app's requests, but a request inside a batch that bills a customer comes back as an `errored` result of type `invalid_request_error`; send it billed to you instead. Separately, a customer's access token used on Message Batches gets a `403 permission_error`, so authenticate as your app's operator service account. An organization that Anthropic has limited to billing customers can't use Message Batches at all.